Lena's team runs report-writing agents on Claude Managed Agents, and she counts bad grades by filtering her traces for error status. The count stays at zero, although she knows that some work was rejected.

Her filter reads the wrong field. In OpenTelemetry traces, the Claude API emits an `anthropic.session.outcome_evaluation` span for an iteration that evaluates a session's outcome. The span's status is unset when the result is `interrupted` and `OK` for any other result, including `failed`.

The verdict is in the string attribute `anthropic.session.outcome_evaluation.result`, which has one of five values:

- `satisfied`
- `needs_revision`
- `max_iterations_reached`
- `failed`
- `interrupted`

Lena should group by this attribute. Filtering it for `needs_revision`, `max_iterations_reached` or `failed` finds evaluations that a status filter misses, because all three have the status `OK`.